To show a user what Claude wrote during a tool-use conversation in Go, loop over the content blocks of the response and print the ones that are text. The SDK represents each block as a flattened struct named `ContentBlockUnion` rather than as its concrete variant, so the variant has to be extracted before it can be checked.

```go
for _, block := range resp.Content {
    if text, ok := block.AsAny().(anthropic.TextBlock); ok {
        fmt.Println(text.Text)
    }
}
```

`AsAny()` does the extraction, and the assertion to `anthropic.TextBlock` selects the text.